Reminders in Zoom Team Chat are handled by three API endpoints, and unlike many Team Chat endpoints they show a single plain scope each, without an `:admin` form. This follows the OAuth reference in the Zoom plugin at `partner-built/zoom-plugin` in `anthropics/knowledge-work-plugins`. Removing the reminder set for a message takes the granular scope `team_chat:delete:reminder`. Viewing reminders takes `team_chat:read:list_reminders`, and setting up a new reminder message takes `team_chat:write:reminder`.